Priyanka, a freelance bookkeeper, is asked by Claude to confirm who she is. She notices that another company's name, Persona, is attached to the process, and she hesitates because she expected to deal only with Anthropic.

That name is expected. Persona Identities, usually shortened to Persona, is Anthropic's verification partner for both identity verification and business verification on Claude. Anthropic picked the company for three qualities: the strength of its technology, its privacy controls, and its security safeguards.

In practice, Persona collects and holds the ID and selfie that Priyanka submits, while Anthropic remains the data controller, meaning it sets the rules for how the data is used and how long it is kept. She can go ahead with her physical government-issued photo ID and a phone that has a camera.